Tomasz administers Claude Desktop for a university research group that reaches its models through an LLM gateway. An announcement in his inbox talks about "client-side checks" ending and "server-side checks" continuing, and he can't tell which parts of his setup those phrases point to.

Both phrases describe reviewers for Auto mode, the Claude Desktop mode in which a safety check examines Claude's actions and blocks the risky ones. "Client-side checks" is the announcements' name for Claude Code's built-in safety check, which ends for all organizations on February 16, 2027, at 10 AM Pacific Time (18:00 UTC). "Server-side checks" refers to the review run by the model provider behind the gateway, which is the default reviewer on gateway deployments. Read that way, the message tells Tomasz that the built-in check is ending and that Auto mode will then rely on his provider's review.